**Letting Claude Cowork read your postmortem template and save the draft beside it**

For Claude to follow your customer-postmortem template and return its draft next to your incident files, those files need to sit together. Drag the template, the war-room export and the CSV of tickets into one folder, then grant Claude access through the Claude desktop app. That folder becomes the working folder in Claude Cowork, serving as both the place the template is read from and the destination for the draft. To keep the template attached, create a project from it.